# Who does what: dividing the work in a Managed Agents webhook integration

Three parties share the work when a server reacts to state changes in Claude Managed Agents: Anthropic, the SDK and your own code. A webhook is a POST request that Anthropic sends to your HTTPS endpoint when a resource changes state. It is an alternative to holding a server-sent events (SSE) stream open or polling.

| Job | Done by |
|---|---|
| Sending the HMAC-signed POST | Anthropic |
| Registering the endpoint and rotating its signing secret | A person, in the Console |
| Checking the signature and the payload's age, and parsing the event | The SDK |
| Ignoring repeats and fetching current state | Your handler |

**The person.** Registration and secret rotation both live on the Console page Manage -> Webhooks. A script cannot take over this row, since there is no programmatic endpoint-management API yet.

**The SDK.** In Python, one call in the beta namespace, `client.beta.webhooks.unwrap()`, verifies the signature, turns away payloads more than about 5 minutes old and returns the parsed event. For another language, look up that SDK's `beta.webhooks.unwrap` binding. Do not write the verification yourself.

**Your handler.** Two jobs remain after verification. The first is deduplication. A delivery may be retried, and `event.id` identifies the event and not the attempt, so keep a record of processed IDs and reply 204 to one you have already handled, with no second action. The second job is retrieval. Payloads are thin: they contain the event type and resource IDs only. To learn what an idle session looks like now, a `session.status_idled` branch asks for it:

```python
session = client.beta.sessions.retrieve(event.data.session_id)
```